For classification, extraction, routing and similar jobs where volume is high and latency matters, the intended model is Claude Haiku 5.5. Most of its work, even agentic coding, should begin at the default effort of `medium`. Strict instruction following, knowledge work or a longer agent task is a reason to pick `high`. The top two of its five effort levels, `xhigh` and `max`, need an eval-proven quality gain, and anyone using them should also check how Claude Sonnet 5.6 compares on speed, cost and performance.